`DISABLE_INSTALLATION_CHECKS` is a Claude Code environment variable that disables installation warnings when set to `1`. Use it only when you manage the installation location manually. On a standard installation it can mask issues, because the warnings that would point to them no longer appear.

```bash
export DISABLE_INSTALLATION_CHECKS=1
claude
```